A software lead at an equipment maker is deciding whether her team could handle its edge applications from inside Claude. She wants the exact names of the operations on offer, for the apps themselves and for shipping new versions.

The IronFlock connector's listing in the Claude marketplace names its tools, the individual operations the connector provides. Those concerning apps include:

```
create_app
edit_app
delete_app
check_app_status
get_app_details
get_app_logs
get_app_repository
```

Those concerning releases and builds include:

```
create_release
edit_release
cancel_release
delete_release
get_build
```

Going by the names, apps can be created, edited, deleted and inspected, while releases have separate tools for cancelling and for deleting. The listing describes the broader capability as deploying, updating and managing applications across distributed edge devices. Her team would need an IronFlock account and API key.